Phone verification codes texted for Claude accounts are temporary. A user whose code isn't working should first check that it is the most recent one received. Clicking "Try again" restarts the verification and sends a new code, and that code should be entered as soon as it arrives.